**How a sample store knows which operation Claude wants**

When Claude requests a memory operation, something has to tell a `view` from any other request. In Anthropic's Go, PHP and Ruby examples for the Claude API memory tool, the in-memory store looks at the `tool_use` block, opens its `input`, and dispatches on the `command` field. What surrounds that dispatch varies. With no memory helper in their SDKs, Go and Ruby programs manage the loop of requests and results directly. A PHP program writes the handler as a closure and hands it to the general-purpose `BetaRunnableTool`. None of these demonstration stores validates paths.